**Search results discarded, useful facts retained**

Facts looked up for one support ticket can apply to the next. In an agent run shown in the Claude Cookbook on November 24, 2025, the full knowledge base search results were dropped from context, but details such as the 1-hour expiry of password reset links and the 5-7 business days needed for refunds survived. They sat in their own section of the summary that replaced the history, ready for the tickets still in the queue. That summary came from SDK-based compaction through `compaction_control` on the Anthropic Python SDK's beta tool runner, `client.beta.messages.tool_runner` (SDK 0.74.1 or later). The recommendation for Opus 4.6 is server-side compaction.